`git.allowed_hostnames` and `git.allowed_push_refs` are the two settings that open Git access on a self-hosted Claude Managed Agents server, and neither has a default. While `git.allowed_hostnames` (`CMA_GIT__ALLOWED_HOSTNAMES`) is unset, the server accepts no repositories at all. While `git.allowed_push_refs` (`CMA_GIT__ALLOWED_PUSH_REFS`) is unset, agents are unable to push. The former lists the Git hosts that a session's repositories can be on, and the latter lists the branches open to pushes.